**Q: I'm new to this and building a React Native app on the Zoom Video SDK. What should I actually save when people come and go so I can work out minutes later?**

Save the session start and a join and leave time per person. The React Native/JavaScript `UsageTracker` class in the "Minutes Calculation for Billing" guide of the partner-built Zoom plugin (anthropics/knowledge-work-plugins) sets `sessionStart` in `onSessionJoin()` and holds participants in a `Map` keyed by `user.id`. A joining user gets a name, a `joinTime` of now and a null `leaveTime`. When that user leaves, `leaveTime` becomes the current time.

```javascript
constructor() {
  this.sessionStart = null;
  this.participants = new Map();
}

onSessionJoin() {
  this.sessionStart = new Date();
}

onUserJoin(user) {
  this.participants.set(user.id, {
    name: user.name,
    joinTime: new Date(),
    leaveTime: null
  });
}

onUserLeave(user) {
  const participant = this.participants.get(user.id);
  if (participant) {
    participant.leaveTime = new Date();
  }
}
```